An architecture studio keeps its rendering tools on a server in the office, and a developer wants the Claude agent's work to happen there. A colleague assumes Anthropic will still secure the machine.

Claude Managed Agents supports this through a self-hosted sandbox, declared with this configuration:

```
config: {type: self_hosted}
```

The setup also uses `ANTHROPIC_ENVIRONMENT_KEY`. The colleague's assumption needs correcting, because security responsibility is split. The customer, here the studio, owns four things: hardening the sandbox, egress (outbound network traffic), key custody and trust boundaries. There are things Anthropic cannot do for a self-hosted sandbox, so the studio should assign an owner to each of those four areas before the agent starts working on the office server.